To hide latency, a .NET developer working on a desktop tool for real-estate agents calls the streaming method first, then loads listing photos, and only afterward begins displaying Claude's property description. The expected head start never shows up: the first words take as long as they did before the reordering.

The tool uses the C# SDK helper for message threads, a Claude API beta (header `message-threads-2026-08-12`) that stores the conversation server-side for a short time so later turns carry only new messages. In C#, calling `thread.SendStreaming(...)` doesn't send anything yet. The request goes out when the code starts to read the stream, for example with `await foreach`.

The photo loading therefore ran before the request existed. To overlap the two, the developer starts reading the stream first and loads the photos alongside it, then reads to `message_stop` so that the helper records the response.